A marketing tool generates short subject lines for newsletters and lets customers pick among several Claude models. The developer wrote one shared configuration to make every model answer without reasoning first, and she left other reasoning options in the same object. Some requests now fail.

Turning off thinking in the Messages API means setting `thinking.type` to `"disabled"` or `"between_tools"`. A model accepts one of these values or neither, so a single shared value can't serve every model. Claude Haiku 5.5 takes `"disabled"` and Claude Sonnet 5.5 takes `"between_tools"`, both at `high` effort or lower, while Claude Sonnet 5.6 always thinks. With either value, the `thinking` object takes no other field. In the Python SDK the two arguments are:

```python
thinking={"type": "disabled"}       # claude-haiku-5-5
thinking={"type": "between_tools"}  # claude-sonnet-5-5
```

She should choose the value per model and remove the extra fields.